**Logging what Claude did in the browser**

An activity log for browsing sessions needs a label for each step, such as "clicked" or "opened a page". Looking inside `input` for that label finds nothing with Claude's browser use tool (`browser_toolset_20260801`): `input` carries only arguments, for example `{"text": "install"}` for a typing step, and `action` is never present. The label sits one level up, on the `tool_use` block itself. Blocks tagged `"toolset_name": "browser"` identify their operation through `name`, with values like `left_click`, `type` or `navigate`.